# MCP servers in Claude Code 2.1.337

Claude Code, Anthropic's agentic coding tool, can call tools supplied by MCP servers. Version 2.1.337 touched how those servers are described, permitted, listed and recovered.

The description changed for hooks, which receive details about MCP servers. Those details gained `built_in`. Claude Desktop sets it on its own servers, and some of those servers run commands or control the computer.

Permission rules changed for one server in particular, the Artifacts server that belongs to Claude Code itself. The `allowedMcpServers` setting used to block it and no longer does. Blocking remains possible through `deniedMcpServers` or through the Artifacts setting of the user's organization.

The server list is also affected by sign-in. Signing in to an Enterprise Admin Console organization now leaves the computer's MCP server list in place unless the console has its own list, and the status line follows the same rule. The computer's managed allow rules and default mode are kept at sign-in without that condition.

Recovery after compaction of a conversation improved in specific setups: on third-party providers, or where telemetry or feature flags are turned off. In those setups Claude now knows which MCP tools it had loaded before compaction and is able to load them again. A neighbouring improvement concerns the input to tool calls. The release detects streamed replies damaged in transit more reliably, with the result that fewer tool calls run on incomplete input.